**A private repository is missing after connecting GitHub in the browser**

You connected GitHub to Claude Code cloud sessions through the browser, but a private repository doesn't show up for selection. With this connection method, an app needs access to the repository before it appears. The fix is to install that app on the owning account or organization at github.com/apps/claude/installations/new and give it access to the repository, or to have an organization owner install or approve it. The app in question is the Claude GitHub App.